"Search Then Inspect Assets" is a two-step pattern in the zoom-mcp skill of the partner-built Zoom plugin, found in Anthropic's knowledge-work-plugins repository. The skill calls it the main MCP (Model Context Protocol) pattern for retrieving summaries, recording references, linked docs and other meeting-related assets. Claude first calls `search_meetings` to find the meeting, then calls `get_meeting_assets` with `meetingId` set to that meeting's ID or UUID.

```text
Step 1:
search_meetings
  q: "product roadmap"
  from: "2026-03-01"
  to: "2026-03-06"

Step 2:
get_meeting_assets
  meetingId: "MEETING_ID_OR_UUID"
```